**Slack conversations with Claude Tag: retrievable through the Compliance API? Which endpoint?**

Yes, for Claude Enterprise organizations, with coverage in beta. Claude Tag sessions started in Slack come from the remote session endpoints:

```
/v1/compliance/apps/sessions/remote
```

In responses they carry the `product_surface` value `claude_tag`. Where the session executed makes no difference to the family. Those running in the cloud in Anthropic-managed environments and those running on a self-hosted runner pool are both returned as remote sessions, so you don't need to check the local endpoints for the self-hosted ones. Authenticate with a Compliance Access Key that has the `read:compliance_user_data` scope; an Admin API key gets 403 Forbidden.